Years of experiments have left a music-licensing developer's shell full of exported variables, and she cannot predict which account the Anthropic CLI (`ant`) will use for a Claude API call.

`ant` checks credential sources in a fixed order and takes the first match:

1. `ANTHROPIC_API_KEY` or `--api-key-stdin`
2. `ANTHROPIC_AUTH_TOKEN` or `--auth-token-stdin`
3. The profile named by `--profile` or `ANTHROPIC_PROFILE`
4. Workload Identity Federation environment variables
5. Claude Models on Google Cloud (Anthropic managed) settings
6. Claude Platform on AWS settings
7. Microsoft Foundry settings (`ant` 2.6.0 or later)
8. Amazon Bedrock settings (`ant` 2.15.0 or later)
9. The active or default profile on disk

A profile is a stored login, and the on-disk default comes last. One exception applies from `ant` 2.17.0: the `--profile` flag makes the request ignore `ANTHROPIC_API_KEY` and `ANTHROPIC_AUTH_TOKEN`. Running `ant auth status` shows which source won.